Someone overloaded by scheduling links a calendar, then mail, and sees `business-pulse` run. An owner struggling to stay organized starts with Desktop folder setup, adds mail, and gets a Desktop folder structure demo. Hiring or job posts calls for mail, then a calendar, and `job-post-builder`. Customer follow-up calls for a CRM, then mail, and `lead-triage`, described as the growth quick-win because it ranks who to call back first. Anthropic's Small Business plugin lists these pairings in the connector priority matrix of its `smb-onboard` checklist.